**Q: Why doesn't the business pulse just sum revenue from all my connected tools?**

Summing them overcounts. The business-pulse skill in Anthropic's Small Business plugin has a double-count rule, which notes that the pulse potentially sees revenue in four places: the ledger, a processor, a storefront, and a POS (point-of-sale system). Adding those together inflates the number, sometimes by more than double. The skill also points to the cost in trust: an owner who spots the inflated figure stops trusting the whole pulse. Its instruction to Claude is "Pick one revenue source and say which." The skill's example line names the source next to the figure:

```
Revenue — AUD 43,200 MTD (source: Xero; Shopify used for product mix)
```